**Q: Someone may have changed the settings on one of our OIDC federation issuers in Claude Platform. Can I see what changed, with old and new values?**

Yes. Query the Claude API's `GET /v1/compliance/activities` for the type `platform_federation_issuer_updated`, which records an update to an OIDC federation issuer (a registered external identity provider). `federation_issuer_id` identifies the issuer, and the optional `updates` array lists the changes. Every entry has `type`, `previous_value` and `current_value`, so the before and after sit side by side.

The entry's `type` names the field that changed. It is one of `ca_cert_pem_sha256`, `check_jti`, `discovery_base`, `issuer_url`, `jwks_keys_sha256`, `jwks_polling_disabled_at`, `jwks_source`, `jwks_url`, `max_jwt_lifetime_seconds`, `name` or `unspecified`. Because `updates` is optional, make sure your code copes with an activity that lacks it.